Finished work, the next step and standing reminders can all be written as plain unstructured text when Claude works on a task across sessions. A completed item might read "Fixed authentication token validation." The upcoming step might read "Next: investigate user_management test failures (test #2)." A reminder might say not to remove tests, since doing so could lead to missing functionality. In Anthropic's state-tracking example for Claude agents, these freeform notes live in a file called `progress.txt`.